Every night, a script at a ferry company exports crew rosters to a file so that a Claude-based planning tool has something to read. The live rosters sit behind Model Context Protocol (MCP) servers in the private network, and the export is stale by morning.

An MCP tunnel on Claude Platform replaces the export. It links a workspace to those private servers, so Claude Managed Agents or the Messages API can call the roster tools directly. The feature is in research preview on the Claude API.

Port managers who hope to ask the same questions in claude.ai aren't served by this tunnel. For claude.ai, the company sets up a separate MCP tunnel in Claude Enterprise, and its network requirements and security model are its own, so they need a separate review.